PitchBook Premium for Claude runs on PitchBook's MCP (Model Context Protocol) server and is intended for PitchBook clients. With it, those clients can search and analyze firms, deals, funds and key players within their AI workflows. According to PitchBook, the result is trusted insights for confident decisions, actionable intelligence and market benchmarking.